**Q: I'm new to WSL. My project sits in a normal Windows folder, and I start Claude Code from `/mnt/c/...`. Everything feels sluggish. Did I install something wrong?**

The location of the project is the likely culprit. Paths under `/mnt/c/` are Windows files being read from inside WSL, and reading them that way carries a known performance penalty that slows Claude Code down.

Move the repository into the WSL filesystem itself, meaning somewhere under your home directory, `~/`, instead of `/mnt/c/...`. Then run `claude` from the repo's new location. The speed difference between the two places is dramatic.